An engineer trims the prompts of a museum audio-guide generator, waits a week, and finds the organization's Claude spend unchanged. The change may still have worked. Usage and Cost Analytics API reports cover the whole organization, including Claude Code and Console use, and the generator shares its API key with the ticketing bot. A key shared across projects blends their traffic, which makes per-project reads unattributable, including the read meant to confirm savings after a change.

Before trusting such a report, he should check the measured footprint against the audited code: the same models, and a believable order of magnitude. On a mismatch, he can reconcile against an estimate from the code and narrow the reads with `products[]`. Filtering with `api_key_ids[]` or `workspace_ids[]` isolates the generator only once it has its own key or workspace.